**Q: I've built plenty of software, so I assume the best way to develop a Claude skill is to write a broad test suite first and iterate against all of it. Is that what works?**

Anthropic reports a different pattern. In its Complete Guide to Building Skills for Claude, it says it has found that the most effective skill creators work on one challenging task, iterating until Claude succeeds, and then extract the winning approach into a skill. According to the guide, this makes use of Claude's in-context learning and gives faster signal than broad testing does. Breadth comes second: once you have a working foundation, the guide recommends expanding to multiple test cases for coverage.